**Viewer's guide: what the Cognition, Gamma and Harvey recording from Code with Claude covers**

claude.com offers a recording of "Building AI-native: Inside the stacks powering Cognition, Gamma, and Harvey," a session from Code with Claude in San Francisco. The questions below match a viewer's interests to what the session addressed.

**Is the interest in systems with more than one agent?** Multi-agent orchestration, the coordination of several AI agents, was one of the topics of the conversation.

**Does the question concern MCP?** The teams discussed MCP, the Model Context Protocol, and the topic was framed as MCP in production.

**Is the goal to design agents that act on their own?** Autonomous agent design was also part of the discussion among the three teams.

**Would it help to hear about compromises as well as designs?** The session took up the tradeoffs that each team had worked through along the way.

**Who took part?** The participants were Cognition, Gamma and Harvey, three teams building AI-native products. Their shared subject was the architectural decisions behind their stacks, that is, the choices about how the technology under each product is structured. The format was a conversation among three teams, so the recording carries the views of more than one company.

The session's page on claude.com has a "Watch recording" link for viewing it.